Chats and files live in a Claude Enterprise organization, where people use Claude apps such as claude.ai. Code can read those chats and files, along with the organization's activity records, through the Compliance API. The chat and file access is specific to Claude Enterprise. For a Claude Console organization, the same API reads activity records, using a Console Admin API key created after the Compliance API was turned on.